**Asking Claude Cowork for a deck, digest and artifact at once**

Getting slides, a team update and a refreshable view of campaign results from Claude Cowork takes a two-sentence request. The first sentence tells Cowork to analyze the campaign's ad performance and build the recap deck, covering "what worked, what didn't, and what we change next time." The second has Cowork post a digest to the team Slack "with the top three movers" and "create a shared artifact I can refresh from the underlying data." Together these form the suggested prompt for an ad performance recap.